A definition in Claude Code's `--agents` JSON takes, besides `prompt`, the following subagent frontmatter fields: `description`, `tools`, `disallowedTools`, `model`, `permissionMode`, `mcpServers`, `hooks`, `maxTurns`, `autoCompactWindow`, `skills`, `initialPrompt`, `memory`, `effort`, `background`, `omitClaudeMd`, and `isolation`. Two fields, `color` and `experimental`, aren't accepted in this JSON. Claude Code ignores them rather than rejecting them.